**My Claude Haiku 3.5 coding bot has a system prompt that says "undo the edit if the tests fail," and it leaned on the editor tool's undo command. Will that still work after upgrading?**

Not through that command. When you migrate from Claude Haiku 3.5 or Claude Haiku 3 to Claude Haiku 5.5, the text editor tool version to move to is `text_editor_20250728`, and it has no `undo_edit` command. Any prompt text or handler code that depends on `undo_edit` needs rewriting.

Check the tool name at the same time. This version is named `str_replace_based_edit_tool`, so both the entry in your Messages API `tools` list and any code that dispatches tool calls by name should use that string.